A browser-based prompt playground has a Java server between its visitors and Claude. Someone proposes an "advanced" text box where any visitor can type extra header names and values, which the server would forward with each request.

The Anthropic Java SDK has methods that would technically carry such values: `putAdditionalHeader()`, `putAdditionalQueryParam()` and `putAdditionalBodyProperty()`, which set undocumented parameters on a params builder. Feeding them visitor text is the wrong use. A value passed to a `putAdditional` method can replace one that the client itself sets, such as a header. And if the same name was already set on the builder, the SDK can send both values.

For security reasons, these methods should receive trusted input data only. The playground can keep its extras as values fixed by the developers, as in `.putAdditionalHeader("Secret-Header", "42")`, and leave the free-form box out.